Counts of files uploaded and downloaded through connectors reached user analytics with Anthropic Go SDK 2.25.0 on 2026-12-18, and a per-user count of tagged requests reached the analytics users report in that same version. Filtering usage and cost by product also widened: Claude Science joined in 2.25.0, after Claude Meetings in 2.22.0 (2026-12-14). Version 2.22.0 had further introduced chat and session tags to the usage and cost reports.